**Q: Set effort to `max` in Claude Code, got an error about thinking being off. Fix?**

Run this:

```
/effort high
```

The error appears when effort `xhigh` or `max` is used while thinking is turned off. Effort is the level that you choose with the `/effort` command. Claude Code 2.1.243 (August 25, 2026) improved the message so that it names three things: the effort level involved, the setting that disabled thinking, and `/effort high` as the fix. Read the message to learn which setting turned thinking off in your session. On versions before 2.1.243, the error did not have this improved wording.